Can AI make loan underwriting faster without bringing in the biases that community lenders exist to correct? The question matters where applicants frequently have thin financial records, lack a credit score and have no history with a bank, since conventional risk models are designed to screen such people out. Decisions on these applicants have traditionally taken hours of conversation. The lender that faced this question, as its Claude case study recounts, was Pacific Community Ventures (PCV).